On Monday morning, Fatima looks at a pile of supplier invoices for her print shop and at a bank balance that will not comfortably cover them all. She also wants to keep a cushion in the account.

The orla-recipe-bills-due skill handles this weekly decision. It belongs to Orla Finance Ai Recipes, a Claude marketplace plugin that packages finance recipes as skills, and it covers bills due this week and what can wait. The skill says which supplier bills to pay now, judged against the cash on hand and a minimum balance that the person sets, so Fatima chooses the size of her cushion herself. It also says which bills can wait and what waiting costs according to the data. She attaches a file, or connects the Orla plugin to work on live books. According to the listing, no skill moves money without her yes.